New hires on Mei's team keep skipping parts of a routine checklist, and she wants one Claude Code command that leads them through it from start to finish.

That is what the command-development skill's `advanced-workflows.md` reference (plugin-dev plugin, `claude-plugins-official`) calls a sequential workflow command: a slash command that guides users through a multi-step process. It lists four key features:

- numbered steps for clarity
- Bash execution for context
- decision points for user input
- next action suggestions

In its pull request review example, a numbered heading is followed by a shell command run with the !` syntax, which brings real data into the step:

```markdown
## Step 1: Fetch PR Details
!`gh pr view $1 --json title,body,author,files`
```

The example ends with a list of choices for the user and an offer to help complete the chosen action. Mei can build her checklist the same way.